**Auto memory (Claude Code)**

Auto memory is the set of notes Claude writes for itself in Claude Code, based on your corrections and preferences. The notes are usually stored per git repository under this directory, and they are shared across worktrees:

```
~/.claude/projects/
```

Auto memory is the Claude-written counterpart to `CLAUDE.md`, the markdown file of persistent instructions that you write for Claude.